**New admin here. If I add a plugin in Claude for Government, does everyone get it, or do people have to opt in?**

That depends on the plugin's install behavior, which every plugin on the **Plugins** card has. There are two options:

- **Auto-install** puts the plugin on every member's Claude Desktop, and members don't have to do anything.
- **Members choose** makes the plugin available, and each member installs it themselves from their organization's plugins in Claude Desktop.

You can switch later. Open the **Plugins** card under **Settings > Config** in the admin portal, set the behavior you want on that plugin's row, and save the change.